Priya maintains internal tooling for a logistics team and has started building a Claude Code plugin. She wants it to talk to the team's shipment service but does not know where written guidance on that lives.

The plugin-dev toolkit in the anthropics/claude-plugins-official GitHub repository contains seven skills, and one of them, mcp-integration (version 0.1.0), covers her case. It explains how to integrate Model Context Protocol (MCP) servers into Claude Code plugins. Its description says it should be used when a user asks to "add MCP server", "integrate MCP", "configure MCP in plugin", "use .mcp.json", "set up Model Context Protocol" or "connect external service". It also applies when the user mentions "${CLAUDE_PLUGIN_ROOT} with MCP" or discusses the MCP server types SSE, stdio, HTTP and WebSocket. Priya's goal matches the phrase "connect external service".